**Attaching a queued job to the request that created it**

Nadia's Python worker pulls jobs from a queue and runs a Claude Agent SDK agent on each. Every job stores the trace context of the web request that created it. The agent's spans land under the worker's polling span, whereas she wants them under the original request.

Normally the Agent SDK injects `TRACEPARENT`, the W3C trace context value, from whichever OpenTelemetry span is active when `query()` is called. That automatic injection is skipped when `TRACEPARENT` is set explicitly in `options.env`, which lets her pin a specific parent:

```python
options = ClaudeAgentOptions(
    env={
        "CLAUDE_CODE_ENABLE_TELEMETRY": "1",
        "CLAUDE_CODE_ENHANCED_TELEMETRY_BETA": "1",
        "OTEL_TRACES_EXPORTER": "otlp",
        "OTEL_EXPORTER_OTLP_PROTOCOL": "http/protobuf",
        "OTEL_EXPORTER_OTLP_ENDPOINT": "https://collector.example.com:4318",
        "TRACEPARENT": saved_traceparent,  # her value, stored with the job
    },
)
```

Python merges `env` over the inherited environment. TypeScript replaces it, so a TypeScript version spreads `...process.env` first. Tracing is in beta.